The holiday gift-finder chatbot at a toy retailer is finished for the season. Its teardown script has to retire the bot's machine identity and the identity provider that was registered only for it, then log when each was retired.

In Workload Identity Federation (WIF) on Claude Platform, the machine identity is a service account (`svac_...`) and the registered provider is a federation issuer (`fdis_...`). The Admin API retires both by archiving. In the Python SDK, each resource has an `archive` method that takes the ID:

```python
import anthropic

client = anthropic.Anthropic()

account = client.organization.service_accounts.archive(
    "svac_01ABCDEFabcdef0123456789XY"
)
issuer = client.organization.federation.issuers.archive(
    "fdis_01ABCDEFabcdef0123456789XY"
)

print(account.id, account.archived_at)
print(issuer.id, issuer.archived_at)
```

Both returned objects include `archived_at`, which the script writes to its log. The client authenticates with an `org:admin` OAuth access token, not an Admin API key.